The create response for a Claude Managed Agents session leaves out the `initial_events` that the request carried. Those events, sent at creation to start the agent's work, are already persisted with server-assigned IDs when the response arrives, yet they are not echoed in it. Listing the session's events returns them with their IDs, as in this Python SDK call:

```python
events = client.beta.sessions.events.list(session.id)
```